**Q: How long should a Corp Dev tear sheet from the S&P Global plugin be?**

The target is 2 pages. The Corporate Development (Corp Dev) template of the tear-sheet skill, in the anthropics/financial-services repository, lets the acquisition-target profile fill both pages as long as the content is substantive. It must not spill onto a third page, with one exception: the user explicitly requests a longer format. If the content exceeds 2 pages without such a request, the template prescribes a fixed cut order, which begins with omitting the Ownership Snapshot entirely.